A university's IT group operates one pool of CI runners for many departments. The team behind a course-catalog assistant asks to leave a permanent, organization-wide admin secret in the runner's environment so that any job can create workspaces.

With the Anthropic Terraform provider, a long-lived organization admin credential should not be kept on a shared runner. The provider isn't the only thing that can see the environment. Provisioners, external data sources, and other providers in the same Terraform configuration can read credentials from it too.

On the Claude API there are two other routes to organization resources. An admin can apply them at a terminal after `ant auth login --profile admin --scope org:admin`. A pipeline can use a Workload Identity Federation profile whose rule grants `org:admin` and targets a service account with `organization_role` set to `admin`. That rule is created in the Claude Console.